Issuer, audience, numeric account ID and account address can all be read from a Google Cloud workload's identity token after decoding it, which helps when setting up federation to the Claude API. They sit in `iss`, `aud`, `sub` and `email` respectively, next to `azp`, `email_verified` and `exp`. For a service account called `inference-worker` in `my-project`, a sample payload (with the IDs shortened) is:

```json
{"iss": "https://accounts.google.com", "aud": "https://api.anthropic.com", "sub": "104892...", "azp": "104892...", "email": "inference-worker@my-project.iam.gserviceaccount.com", "email_verified": true, "exp": 1775527120}
```